**Scope and sequence in the self-hosted Claude Managed Agents sandbox migration**

Google Kubernetes Engine (GKE) upgrades replace the `v1alpha1` API of the Agent Sandbox add-on, which self-hosted Claude Managed Agents uses for its sandbox pods, with `v1beta1`. The move consists of six steps in a fixed order, followed by a check of the migration. Some act on the cluster, and others repeat for every environment.

| Step | Action | Scope |
| --- | --- | --- |
| 1 | Get GKE to serve both APIs | Cluster |
| 2 | Edit the sandbox values file | Each environment |
| 3 | Switch to the upgraded chart | Each environment |
| 4 | Store every object as `v1beta1` | Cluster |
| 5 | Record `v1beta1` as the only stored version | Cluster |
| 6 | Update owner references | Each environment's namespace |

Step 4 reaches every namespace. Where other applications also rely on Agent Sandbox, their objects are migrated before it begins.

Step 5 edits the status of four custom resource definitions (CRDs), a single time per cluster. The first command is:

```bash
kubectl patch crd sandboxes.agents.x-k8s.io --subresource=status \
  --type=merge -p '{"status":{"storedVersions":["v1beta1"]}}'
```

The same patch goes to the `sandboxclaims`, `sandboxtemplates`, and `sandboxwarmpools` CRDs, each suffixed `.extensions.agents.x-k8s.io`. Omitting it causes later GKE versions to turn away new sandboxes. Running it early is also harmful. Nothing in Kubernetes confirms that step 4 was completed, and an overlooked object can be neither read nor deleted after `v1alpha1` disappears.

Step 6 concerns cleanup. It looks through `pvc,secrets,pods,services` for objects whose `.metadata.ownerReferences[0].apiVersion` reads `agents.x-k8s.io/v1alpha1`, and a JSON patch replaces that value with `agents.x-k8s.io/v1beta1`. Volumes and Secrets then don't outlive deleted sandboxes. On a cluster whose admission policy rejects the Secret edits, the loop runs without Secrets, and the `<sandbox-name>-nonce` Secrets of pre-move sandboxes need deleting whenever such a sandbox is deleted.